**Q: Where does Claude for Desktop keep its MCP server settings? I looked on my laptop and can't find any file.**

Claude for Desktop reads its Model Context Protocol (MCP) servers from `claude_desktop_config.json`. If the file doesn't exist yet, you have to create it yourself. Its location depends on the operating system:

| System | Path |
|---|---|
| macOS | `~/Library/Application Support/Claude/claude_desktop_config.json` |
| Linux | `~/.config/Claude/claude_desktop_config.json` |
| Windows | `$env:AppData\Claude\claude_desktop_config.json` |

Open it in a text editor. With VS Code installed, the macOS command is as follows, with the space in the folder name escaped:

```bash
code ~/Library/Application\ Support/Claude/claude_desktop_config.json
```

On Windows, run this in PowerShell:

```powershell
code $env:AppData\Claude\claude_desktop_config.json
```